**Resumed session won't start. Claude Desktop, SSH host, Amazon Bedrock. Our launcher sets `ANTHROPIC_BEDROCK_BASE_URL` to the company gateway. Related?**

Yes, that setting stops it. A corporate launcher, the program on the host that starts Claude Code, must send requests straight to Amazon Bedrock to support `/resume`. A resumed session doesn't start if the launcher points requests at a proxy or gateway, and `ANTHROPIC_BEDROCK_BASE_URL` is one place where that can happen.

Remove the gateway address from the launcher if you want users to continue sessions that are saved on the host. The device has a matching condition: `inferenceBedrockBaseUrl` must be unset or name Amazon's own Bedrock endpoint, and a proxy or gateway address there hides `/resume`.